**Who can receive an emailed sign-in link**

Eligibility for Claude for Government's single-use emailed sign-in link depends on domain verification. With no verified domain in the tenant, tenant administrators alone can get one. Once any domain is verified, a tenant administrator or Primary Owner has to request the link with an address at a domain the tenant has verified. The web portal's response does not confirm that a link went out, since every request leads to the **Check your email** page.